**BlockchainQuery tools for Ethereum and similar networks: what are the names?**

The Claude marketplace listing for the BlockchainQuery plugin shows nine tools for EVM (Ethereum Virtual Machine) networks, the family that includes Ethereum, Arbitrum, Base, Polygon and Optimism. Six of them follow a "get" pattern: `evm_get_balance`, `evm_get_block`, `evm_get_transaction`, `evm_get_receipt`, `evm_get_logs` and `evm_get_token_info`. The remaining three are `evm_call`, `evm_call_contract` and `evm_estimate_gas`. Take care with the two similar names, since `evm_call` and `evm_call_contract` are listed as separate tools. EVM has more listed tools than any other protocol in the plugin.